An engineering firm's simulation assistant has to run analysis scripts on a workstation cluster that the firm already operates. A second assistant, which only drafts summaries, has no such tie, and nobody wants to maintain servers for it.

In Claude Managed Agents, the environment's `config.type` decides where an agent's tools (bash commands, file operations, code) execute. It takes one of two values:

| `config.type` | Where tools run |
|---|---|
| `"cloud"` | In a container on Anthropic's infrastructure |
| `"self_hosted"` | On your own infrastructure |

The simulation assistant's environment should be `"self_hosted"`, and the summary assistant's should be `"cloud"`. What `self_hosted` moves is tool execution; the agent loop runs on Anthropic's orchestration layer.